The `model`, `system` and `tools` settings in Claude Managed Agents belong to the agent object, the persisted configuration created with `POST /v1/agents`. They specify the model, the system prompt and the available tools. A session, which is one stateful interaction with that agent, may override them. Such an override is scoped to that single session and applies nowhere else.